The three-round rubric check is a safeguard in eval hill-climbing for a Claude-powered app. It applies to a failure bucket, meaning a group of related failing cases, that has resisted three rounds of added content that looks correct. At that point the bucket's rubric should be re-read before a fourth round of content is written. The check guards against grader drift, where a subtly wrong rubric or a stale canonical answer keeps a feature from moving.